**Assumptions of the async tools tutorial program**

The async tools tutorial program for Claude Managed Agents (beta) is a Python client that runs a custom tool named `deploy` in the background and messages the agent in the meantime. It rests on three assumptions. The agent makes one `deploy` call. There is no budget. Apart from that deploy, no other call waits on you. An application with several deploy calls, a budget, or additional calls that wait on you falls outside what the program was written for.